**A rejected result isn't lost**

An async tool result that a Claude Messages API message thread turns away can still reach Claude. Take the conversation that your application saved, add the result, and send it all as a new create request, which takes any result that an unthreaded request would. Be ready to repeat this, since the replacement thread may expire as well and some threads fail on every request with a later result. The procedure recovers from the 404 error `thread_not_found`.